**Is a paused status a reliable sign that a schedule is failing? I ask because we have async tools enabled on several deployments.**

For async tools it isn't. When a Claude Managed Agents scheduled deployment (beta) runs its sessions with async tools and a run's session can't use them, that run fails with `session_creation_rejected_error`, and the deployment doesn't pause. Watch the deployment runs rather than the paused state. Should the runs keep failing this way, update the deployment to turn async tools off, as in this Python SDK call:

```python
client.beta.deployments.update(
    deployment.id,
    async_tools={"type": "disabled"},
)
```

Send `{"type": "disabled"}` rather than `null`, which gets a 400 error.